**Moving a reference document behind a tool or skill**

Putting a document behind a tool or skill means taking it out of the Claude API prompt and letting the model go and look up the part it needs. The technique cuts cost when a large reference text would otherwise be included in every prompt. Two conditions rule it out. One is that each call needs most of the document instead of a single section. The other is eval evidence: misses on cases that hinge on rules the model now has to go looking for.